No second request is needed to collect attestation changes when a pipeline already requests the Compliance API Activity Feed without narrowing it by type. Calls to `GET /v1/compliance/activities` return those changes mixed in with everything else the feed holds. To find out whether an existing pipeline qualifies, look at its `activity_types[]` values. A filter that omits Security posture activities excludes them, and an absent filter lets them through. In the response's `data` array, they are the elements whose `type` is `org_security_control_attestation_updated`.